**Getting notified of new EFS Safety Cases on Bedrock**

*Nobody on my team wants to check a bucket by hand every morning. We offer EFS to our customers through Amazon Bedrock, so how do we find out when a new Safety Case shows up?*

Use S3 event notifications. On Amazon Bedrock, they take the place of the alert setup described for Enterprise Frontier Safeguards (EFS) on Claude Platform. A Safety Case is created when automated review finds possible misuse, and on Bedrock it arrives only as a file under `review-cases/` in the bucket.

Timing matters, because a response is due within 7 calendar days of the Case's arrival. If an end customer's Cases go unanswered and Anthropic can't reach you, that end customer might lose access to the models that EFS covers.